Oskar is building the company proxy that will sit between developers' Claude Code sessions and Amazon Bedrock. His habit is to normalize response headers and reformat streamed output, and he wants to know whether that is safe here.

It isn't. Amazon Bedrock streams `InvokeModelWithResponseStream` responses in a binary event-stream format with this header:

```text
Content-Type: application/vnd.amazon.eventstream
```

A gateway or proxy between Claude Code and Amazon Bedrock must forward the response body and its headers, including `Content-Type`, as Amazon Bedrock sent them. Rewriting the header produces an error that begins `Bedrock streaming response has content-type`. Dropping the header while re-emitting the stream as server-sent events pushes Claude Code onto a slower non-streaming path on every turn.

Oskar configures the proxy to pass the body and the `Content-Type` header through unmodified, which fixes both the error and the fallback.